A newly appointed transformation officer at a utility is eager to start ranking agent ideas, but her executives disagree about how much change they want. The playbook of Anthropic's forward deployed engineering (FDE) team puts that conversation first. According to "How Anthropic's engineers turn ideas into AI agents" (December 7, 2026), a company needs to define its AI strategy and its expected place in the AI ecosystem before prioritizing use cases. Successful agent programs, the team says, start with a clear ambition and alignment between company leadership and the transformation office. Ambition shapes which use cases get prioritized and how close to the frontier they are. Pace shapes the approach, with three options named: transform piece by piece, run transformation in multiple places at once, or spin up a mirror of the organization built from the ground up in an AI-native way.